SuperBooks connector credentials, which Claude uses to work on a user's SuperBooks bookkeeping account, come with two controls described in the Claude marketplace listing. They are rate-limited to 120 calls a minute, and they can be revoked instantly from Settings > Developer. SuperBooks is bookkeeping software for freelancers and small teams.